A script that puts a manifest version such as `1.5.0` into a version URL of the Claude Enterprise Plugins API receives `400`. A script that puts in a real version ID belonging to a different plugin receives `404` instead, since the ID is not a version of the requested plugin. What separates the two cases is the `pluginver_` prefix on `{version}`: values missing it are rejected with `400`, apart from the literal `latest` where an endpoint allows it, and prefixed values that match nothing for that plugin are not found.